Next quarter's budget for a furniture-assembly helper is due, and the developer's estimate multiplies token volume by one flat price, whichever location setting a deployment uses.

On Claude Models on Google Cloud (Google managed), price depends on the endpoint type, which the client's region value selects. For Claude 4.5 and later models, multi-region endpoints (`"us"`, `"eu"`) and regional endpoints (such as `"us-east5"`) cost 10 percent more than the global endpoint (`"global"`). Claude Haiku 4.5 usage that would cost $200 on the global endpoint comes to $220 on either of the other types. In the regional case, the premium reflects infrastructure costs for dedicated regional capacity.

The estimate therefore needs a 1.1 multiplier for every non-global deployment on those models. Deployments with flexible data residency avoid the premium by using `"global"`. Google Cloud sends the invoice, and its Generative AI pricing page lists the prices.